The serious adverse event (SAE) table is one of several dedicated displays required by the safety analyses in Anthropic's clinical-trial-protocol skill (anthropics/healthcare). It is a separate, detailed table giving frequency by System Organ Class and Preferred Term, relationship to the study intervention, and outcome: resolved, ongoing, fatal, or resolved with sequelae. Adverse events leading to discontinuation get their own table. Deaths are presented as individual participant listings with narratives covering cause, relationship to the intervention, and timing relative to the last dose.